**Wiring up automations in Customer.io gets complicated. How does Claude know how to do it properly through the connector?**

The Customer.io connector gives Claude two kinds of guidance. The first is a set of skills that are kept current on the server, which Claude reaches with the `cio_skills_list` and `cio_skills_read` tools. The second is schema lookup through the `cio_schema` tool. According to the connector's listing in the Claude marketplace, these guide Claude through complex work such as automation wiring, segment conditions, and email design. The guidance is scoped to your account's plan on Customer.io.